A team lead, Henrik, uses a Claude Code plugin that comes from a marketplace hosted on claude.ai. The version Claude Code shows for it doesn't match the `version` written in the plugin's manifest, and he suspects he installed the wrong copy.

The mismatch doesn't point to a wrong install. For a plugin from a marketplace hosted on claude.ai, the version that claude.ai records for the plugin is its version. Claude Code doesn't read the manifest's `version` field for such a plugin.

This differs from a marketplace added by source, where, for every source type except `command`, the manifest's `version` comes first. Claude Code detects updates by comparing the version it computes with the one recorded in `installed_plugins.json`, so for Henrik's plugin the value to compare is the one claude.ai records.